If an answer based on a fetched article comes back from the Claude API without any passage references, check the tool definition first. Web fetch leaves citations disabled unless the request turns them on, whereas web search has them enabled at all times. To let Claude point to particular passages in fetched documents, add the `citations` parameter, as in this Python `tools` argument:

```python
tools=[
    {
        "type": "web_fetch_20250910",
        "name": "web_fetch",
        "citations": {"enabled": True},
    }
]
```